**`resources/read` of `SKILL.md` outside the skill-loading path**

A `resources/read` of an Agent Skill's `SKILL.md` that comes from a generic resource-reading tool, a resource browser or a user inspecting the server MUST NOT be treated as a load. SEP-2640 (MCP Skills Extension, created 2026-04-23, Final) says such a read grants no approval, opens no acting-on window and confers no standing on the skill's supporting files. A host returning the content to the model SHOULD handle it like any other resource read. To make the read load the skill, the host routes it through its skill-loading path, which verifies content and applies approval.